Sites that demanded a client certificate could stop loading in Claude Desktop's built-in browser and preview panes after the update to v5.11492.0, released on 2026-11-12. That release restricted certificates to an administrator's list of sites, a change marked as breaking, and unmanaged devices had no way to add anything to the list. A proxy that itself required a certificate also had to be covered: it was entered in `host:port` form, or the wildcard `*` was used when the proxy's request came during each site's own connection. The list was the string array `builtinBrowserClientCertificateHosts`.